Lyro is the AI agent built by Tidio, a customer service platform focused on e-commerce, and it runs on Claude. According to Anthropic's customer story about Tidio, Lyro lets e-commerce businesses resolve up to 90% of their customer inquiries automatically. The 90% figure is given as an upper bound ("up to"), not as an average across all businesses that use the agent.